**Q: My plan for agent identity on self-hosted Claude Managed Agents: have the agent start sending its signed token today, and let the gateway team add validation next sprint. Any harm in that?**

Yes, that order can break the agent. Agent identity has your server sign a short-lived JSON Web Token (JWT) naming the agent and send it with the agent's MCP calls. If the MCP server or gateway on the other end isn't yet set up to accept those tokens, the agent's calls can fail. Reverse the plan: the gateway team first makes the gateway accept that agent's tokens, which it checks against the public keys you publish. Only after that work is done should the agent begin to send them.